*From a DevOps engineer:* The author swears this Agent Skill is fully offline. How do I check that claim myself?

**Answer:** Search the Skill for network access patterns, and cover its instructions as well as its scripts. The terms enterprise reviewers look for are `http`, `requests.get`, `urllib`, `curl`, and `fetch`. One recursive shell search over the whole directory reaches markdown and code together:

```bash
grep -rnE 'http|requests\.get|urllib|curl|fetch' my-skill/
```

Read every match in context. For any external URL that the Skill references, confirm that it points to a domain you expect. Network access is rated High concern because it is a potential data exfiltration vector.